**Q: I have a directory full of request and response JSON files from Claude Code. One transcript message looks odd, and I'd like to see the exact API call behind it. Do I have to open the files one by one?**

No. When you set `OTEL_LOG_RAW_API_BODIES=file:<dir>`, Claude Code keeps an index at `<dir>/index.jsonl`, and reading it is the way to find the files behind a transcript message. The index file requires Claude Code v2.1.274 or later.

For each response it logs, Claude Code appends one JSON line with these fields: `timestamp`, `session_id`, `query_source`, `model`, `request_id`, `message_id`, `message_uuid`, `request_file` and `response_file`. Find the line for your message, and `request_file` and `response_file` identify the two bodies.